**Decision guide: does the ClickHouse connector for Claude cover a backup or ClickPipe question?**

The ClickHouse connector, found in the Claude marketplace, connects Claude to a user's ClickHouse Cloud databases and lets that user query and explore the data by conversing naturally. Two checks help in deciding whether it suits an operational question.

**Is the data in ClickHouse Cloud?** The listing describes the connector entirely in terms of ClickHouse Cloud, beginning with the sentence "Connect Claude to your ClickHouse Cloud databases." A user whose databases are there meets this condition.

**Which subject does the question concern?** Service backups can be monitored and ClickPipe configurations can be inspected. The table matches sample questions to the tool whose name fits.

| Sample question | Tool |
|---|---|
| Which backups does this service have? | `list_service_backups` |
| What are the details of this backup? | `get_service_backup_details` |
| How are this service's backups configured? | `get_service_backup_configuration` |
| Which ClickPipes exist? | `list_clickpipes` |
| How is this ClickPipe configured? | `get_clickpipe` |

Both groups have a listing tool. The backup group adds two retrieval tools, one for details and one for configuration, while the ClickPipe group adds a single one.

The stated scope for these subjects is monitoring backups and inspecting ClickPipe configurations. A question that asks to see the state or setup of either falls inside that scope, and the user can put it to Claude in the same conversation used for exploring data.